**Opening up part of a website instead of all of it**

Rashid administers Claude Tag for a logistics company. The dispatch team wants Claude to consult a carrier's rate tables, which sit in one area of a very large site that also hosts forums, a shop and marketing pages. He would rather point Claude at the rate tables than allow the entire domain.

Access bundles in Claude Tag include a list of allowed domains. In the Claude Code 2.1.352 release (December 17, 2026), Claude Tag added path patterns to those allowed domains, so admins can allow only some paths on a domain. Rashid adds the carrier's domain to the access bundle together with a path pattern that covers the rate tables, and the allowance is limited to the paths that the pattern matches.